**Which `def.yml` key holds which setting**

When writing a custom classifier for Claude Approvals, the question you want asked about a pull request goes in `prompt`, and the answers the model may choose go in `outputs`. The Claude model that should answer is named in `model`, where `opus` selects an Opus model. A one-line summary of what's being asked belongs in `description`, and the file format's version, `1`, belongs in `version`. All of these live in the classifier's `def.yml`, which may also set `inputs`, `tools`, and `budget`. Team and Enterprise organizations have Claude Approvals in public beta.